**Organization settings > Tunnels: archiving in a compromise**

**Organization settings > Tunnels** is where a Claude Enterprise Owner archives a compromised MCP tunnel, unless it is archived already. The Owner opens the tunnel's three-dot menu and selects **Archive**, which closes the tunnel's connections. Next, the Owner tells the engineer who runs the tunnel stack. The action is permanent, and the organization has to add its connectors again afterward, with new URLs.